Aisha prepared a slide showing Claude project activity by department for a consulting firm, and a colleague pointed out that the department figures add up to more than the company total.

That is how `group_by[]=rbac_group_id` behaves on the Claude API's beta Get Chat Project Usage endpoint, `GET /v1/organizations/analytics/apps/chat/projects`, available on Claude Enterprise plans with a `read:analytics` key. A user is attributed to every RBAC (role-based access control) group they held at any point during each covered UTC day. A consultant in two groups, or one who switched groups midday, appears under both. The grouped rows are therefore not an exclusive partition and can sum above organization-level totals. Aisha can keep the per-group rows for comparing departments, avoid showing them as slices of one whole, and take the company figure from a request without that grouping.